# Decision guide: where to set Claude Code's marketplace lists

Administrators restrict Claude Code plugins with the `strictKnownMarketplaces` allowlist and the `blockedMarketplaces` blocklist. Each list names marketplace sources, meaning the git repository, URL, or local path a plugin catalog is fetched from, and neither looks at an individual plugin's entry within the catalog. The place you set the lists determines who enforces them.

**Choose the claude.ai admin console if claude.ai should check the lists too.** Claude Code enforces both in sessions that read server-managed settings. In addition, claude.ai consults them whenever someone in the organization adds a marketplace from a git repository, either on claude.ai or from the Desktop app's **Customize** or **Plugins** page outside the Code tab. The check covers a marketplace a member adds for their own account as well as one added organization-wide. A repository is refused when the allowlist doesn't allow it or the blocklist names it.

Two gaps remain on this route:

* A marketplace added before you set the lists, whether personal or organization-wide, isn't checked again by claude.ai.
* Uploaded plugins aren't checked by claude.ai.

**With a managed settings file, OS-level policy, or another managed source, only Claude Code enforces the lists.** It does so wherever it reads that source. claude.ai doesn't read it, so marketplaces added there aren't compared with those lists.

**If groups receive different settings**, look at the catch-all configuration, **Everyone else**. Its allowlist is the one claude.ai uses for a marketplace added for the whole organization.